Halfway through a run of engraved trophies, a sign shop employee spots a misspelled name and interrupts the agent. The laser keeps cutting, and the result that the shop's client sends afterward changes nothing.

The agent runs in a Claude Managed Agents (beta) session with async tools, so the engraving call was open while the shop's own code drove the machine. The server can close a call while that code is running it, and an interrupt is one such occasion. Closing happens on the server only: the client's code keeps running, and the result that it later sends is ignored. A self-hosted worker can also still run a closed call.

To react in time, the client should keep reading the event stream during the job and watch for the server's error result for that call. Halting the laser is then up to the shop's code.